**My status bar code assumes that every `tool_use` block from Claude Opus 5.5 has a progress update in front of it. Safe assumption?**

It isn't. Progress updates are short notes between tool calls, returned as thinking blocks, and Claude Opus 5.5 can skip one or write a short remark as a text block instead. This holds with the Messages API beta setting on (`thinking.display` set to `"updates"`, plus the `thinking-display-updates-2026-08-18` beta). Handle both cases by treating each block type independently, as in this Python loop over the API `response`:

```python
for block in response.content:
    match block.type:
        case "thinking" if block.thinking:
            print(f"Update: {block.thinking}")
        case "tool_use":
            print(f"Tool call: {block.name}")
        case "text":
            print(block.text)
```

A tool call with no preceding update still prints, and so does a text remark.